**A keyword switch that picks the right instructions**

A catering company's assistant has a how-to for scaling recipes, another for costing a menu, and a small script that converts units. The developer wrote a router that scans each user message for words like "servings" or "price" and pastes in the matching how-to. It misfires whenever people phrase things differently.

Agent Skills on Claude Platform replace the router. A Skill is a reusable package of instructions, metadata and optional scripts, and Claude uses it automatically when it is relevant to a task.

The recipe-scaling how-to becomes the instructions of one Skill, with metadata about the Skill and the unit converter as its script. Menu costing becomes a second Skill with no script, since scripts are optional. Skills that you write and upload to your workspace like this are called Custom Skills.